The TypeScript calls `client.beta.agents.create()` and `client.beta.sessions.create()` together bring a Claude Managed Agents session into being. The first defines what the agent is: its name, model, system prompt and tools. The second takes the resulting `agent.id`, the ID of an environment (the template for the container where tools execute), and optional settings such as `async_tools` and `title`.

```ts
const agent = await client.beta.agents.create({
  name: "Coding Assistant",
  model: "claude-opus-5-6",
  system: "You are a helpful coding agent.",
  tools: [
    {
      type: "agent_toolset_20260401",
      default_config: { permission_policy: { type: "auto" } },
      configs: [
        { name: "web_fetch", enabled: false },
        { name: "web_search", enabled: false },
      ],
    },
  ],
});

const session = await client.beta.sessions.create({
  agent: agent.id,
  environment_id: environmentId,
  async_tools: { type: "enabled" },
  title: "Hello World Session",
});
```